Claude Opus 4.7 introduced the tokenizer that Claude models currently use to split text into tokens. Under it, 1M tokens corresponds to roughly 555k words, or about 2.5M Unicode characters. Models that came before it fit more text into the same count, about 750k words per 1M tokens. These are approximations, useful for judging how much text a 1M-token context window can hold.